**Q: All the test prompts for my Agent Skill sound like me: tidy and detailed. Does the wording matter if the task is the same?**

It does. Test prompts for Agent Skills evals should differ in phrasing, in level of detail and in formality, since one thing evals check is whether the skill works reliably across varied prompts.

Make some of them casual:

> hey can you clean up this csv

Make others precise:

> Parse the CSV at data/input.csv, drop rows where column B is null, and write the result to data/output.csv

The first is loose and informal, while the second names the input path, the exact rule and the output path. A good set includes both styles.